Maven users preparing a Java application for Claude in Amazon Bedrock (`bedrock-mantle`) declare more than the base Anthropic SDK. A second, Bedrock-specific dependency sits beside it, under the same `com.anthropic` group and at the same 3.27.0 version:

```xml
<dependency>
    <groupId>com.anthropic</groupId>
    <artifactId>anthropic-java</artifactId>
    <version>3.27.0</version>
</dependency>
<dependency>
    <groupId>com.anthropic</groupId>
    <artifactId>anthropic-java-bedrock</artifactId>
    <version>3.27.0</version>
</dependency>
```

If a build lists only `anthropic-java`, the entry still to add is the one whose `artifactId` is `anthropic-java-bedrock`.